**Design Note: What to Defer and What to Cache in a Claude API Agent**

This note covers a Python agent with a large tool set, a long system prompt and a multi-call loop. Its input falls into two groups: content that only some tasks need, and content that every call repeats.

**Content only some tasks need is deferred.** Progressive disclosure means keeping context out of the prompt until the model needs it. For tools, the mechanism is tool search. Tools marked `defer_loading` are left out of the prompt, and the model's search loads the ones it needs. The payoff tends to arrive once tool definitions exceed about 10,000 tokens, so the size of the definitions should be measured first. Skills do the same job for instructions. Parts of the system prompt move behind a skill and load only when a task calls for them. Deferring can add an extra call or more tokens downstream, so an eval decides whether each deferral stays.

**Content every call repeats is cached.** Prompt caching stores it so later calls don't reprocess it. The loop uses three explicit cache breakpoints, which are markers for where a cacheable stretch of the prompt ends. They sit on the system prompt, the first user turn and the newest user turn:

```python
system = [{"type": "text", "text": prompt, "cache_control": {"type": "ephemeral"}}]
...
messages = list(history)
for k in {0, len(messages) - 1}:
    *before, last = messages[k]["content"]
    messages[k] = {"role": "user", "content": [*before, {**last, "cache_control": {"type": "ephemeral"}}]}
```

On each request the history is copied, and `"cache_control": {"type": "ephemeral"}` is added to the last content block of the first message and of the newest one. The request then sends `system` and `messages`.